A seasonal events agency spins down a Claude Enterprise organization after a large expo. The next morning, its log collector can't read anything, and the developer fears that the history of security sign-offs was wiped.

The history remains. The sign-offs are attestations, people's recorded statements about controls on the Security posture page in claude.ai, and the activities about them sit in the Compliance API's Activity Feed. That feed retains activities for 6 years, and deleting an organization doesn't remove its attestation activities.

What broke is the credential: an organization's own keys stop working when it is deleted. A collector that depends on such a key has to finish its reads before the deletion. Reading these activities takes a key that covers the organization and holds `read:compliance_activities` or `read:org_audit`.